A freelance developer who juggles several client repositories wants a running record of when her Claude Code settings changed and which file was touched. A `ConfigChange` hook, a shell command that Claude Code runs when settings or skills files change during a session, can write that log. She adds it to `~/.claude/settings.json` with an empty matcher:

```json
{
  "hooks": {
    "ConfigChange": [
      {
        "matcher": "",
        "hooks": [
          {
            "type": "command",
            "command": "jq -c '{timestamp: now | todate, source: .source, file: .file_path}' >> ~/claude-config-audit.log"
          }
        ]
      }
    ]
  }
}
```

The command needs `jq` installed. Each `ConfigChange` event appends one JSON line holding the timestamp, source, and file path, though some changes skip the hook. To check that it works, she leaves a session running, edits a settings file in another editor, and opens `~/claude-config-audit.log`.